All Anthropic API users had access in the Console from September 10, 2024, the day Anthropic announced its new feature for handling several Claude deployments at once. The first step for a developer is to create one of the feature's environments together with an API key scoped to it, which Anthropic calls a workspace-scoped API key. The environment created in this step is a Workspace in the Anthropic API Console.